**Q: I assumed that EFS approval applies company-wide, so every Claude organization we own inherits it automatically. True?**

It isn't automatic. On Claude Platform, you apply once for the whole company, but an organization can't use Enterprise Frontier Safeguards (EFS, in beta) until it's linked to your company in the Verification Portal, Anthropic's site for applying to programs. Decide which organizations to link before you start setup, because your company can't undo a link itself. If the setup prompts leave out an organization that you need and don't say why, contact support. Linking isn't the last step either: EFS is on only after you accept the terms and set up a workspace.